**Q: I've run `claude update` three times and the API still rejects my Claude Code version as too old. Why won't it go higher?**

Check your release channel. On the stable release channel, `claude update` doesn't move you past the newest stable release, and that release can still be below the minimum version a model or your organization requires. The 400 error `claude_code_version_too_old` then keeps appearing however often you update.

Move to the latest channel, run `claude update` again, and start a new session. If your organization pins your channel or your version through managed settings, ask your admin to change it.